Do model calls from your own agent server to Claude in Microsoft Foundry fall under legacy zero data retention (Legacy ZDR)? They do if Anthropic has enabled Legacy ZDR for the Azure subscription containing your Foundry resource, and in that case the coverage matches what any other Foundry call receives. This is the rule for self-hosted Claude Managed Agents. ZDR on a different subscription or on a Claude Console organization doesn't satisfy it.